Testers keep stalling at the first prompt of Omar's setup command, which reads "Choose option?" and gives no hint of what is being chosen.

The command-development skill in Anthropic's plugin-dev plugin uses that very wording as the thing to avoid when writing questions for AskUserQuestion, the tool that Claude Code slash commands use to ask multiple-choice questions. Its guidance has five points:

- Be specific: "Which database?" rather than "Choose option?"
- Describe pros and cons in the option descriptions.
- Make the question text stand alone.
- Help the user make an informed choice.
- Stay concise: headers of at most 12 characters, descriptions of 1-2 sentences.

The header is the short label attached to a question, and the 12-character cap is for clean display. Omar should name the subject in the question, shorten any long header, and give each option a sentence or two on its trade-offs.